Anthropic's clinical-trial-protocol skill, in its Section 10.4 guidance, has a protocol describe what may happen to stored biospecimens such as blood, tissue and other samples. Specimens are coded or deidentified. Future research is unspecified at the time and may include genetic/genomic research, biomarker discovery or other exploratory work. Sharing with academic or commercial researchers is possible, as is commercial use, which brings no financial benefit to the participant. Results of future research are not returned to participants unless they are clinically actionable and the institutional review board (IRB) has approved it.